**`PostToolUseFailure` (Claude Code hook event)**

`PostToolUseFailure` is one of Claude Code's hook events, the lifecycle points at which user-defined handlers run automatically. It runs when a tool that had started executing fails. Two situations count as a failure: the tool threw an error, or an MCP tool returned an error result. Typical handlers for this event write the failure to a log, send an alert, or pass corrective feedback to Claude.